**Q: New to MCP auth here. Someone already has a client ID for the authorization server. How is my client supposed to take it in?**

That case is called pre-registration, which fits when the client and server have an existing relationship. The Model Context Protocol (MCP) specification, revision `2026-07-28`, says that MCP clients SHOULD support an option for static client credentials, such as those that a pre-registration flow supplies. The option could take either of two forms:

1. Hardcode a client ID, plus client credentials if applicable, specifically for your MCP client to use with that authorization server.
2. Present a UI in which users enter these details after registering an OAuth client themselves, for example through a configuration interface hosted by the server.

In both forms the credentials are specific to the authorization server that issued them.